**Can I dodge this 429 by paying for the request myself?**

*Customer-billed calls started returning `enforced_spend_limit_reached`. I'm new to this. Could I switch them to our own bill until things clear?*

Switching the payer won't get the request through. In Claude Platform linked billing (beta, Claude API), 429 `enforced_spend_limit_reached` means your own organization has reached the monthly spend cap of its usage tier. Sending the request again doesn't help, whether the customer is billed or you are.

You have two ways forward: request a higher monthly spend cap for your organization, or wait for the next month to begin (UTC). Asking the customer won't solve it, because their spend cap for your app isn't the cause. That cap is one possible cause of a different error, 402 `linked_organization_spend_limit_reached`.